The network administrator at a university observatory is writing IPv6 rules for a telescope-log assistant. The assistant calls the Claude API, and Anthropic also makes tool calls to the observatory's MCP server. She expects to find two IPv6 ranges, one per direction, and can locate only one.

Anthropic lists a single IPv6 range, `2607:6bc0::/48`. It's an inbound range, meaning your network connects to it to reach the Claude API, Claude Console and claude.ai, so it belongs in the rules for outgoing connections. For the tool calls that Anthropic sends to the MCP server, the listed outbound ranges are IPv4: `160.79.104.0/21` and `153.61.208.0/20`.

One exception applies to the IPv6 range. API requests made on Claude Platform on AWS or Claude Models on Google Cloud (Anthropic managed) don't use it, since they go to the cloud provider's endpoint.